The ordering rules for `messages` in a Claude API request are short. First, the array begins with a message whose role is `user`. Second, two or more neighboring messages may share a role, and the API joins them into a single turn. This TypeScript history satisfies both rules: it opens with `user`, and its first two entries are treated as one turn.

```typescript
const messages: Anthropic.MessageParam[] = [
  { role: "user", content: "I have flour, eggs and milk." },
  { role: "user", content: "What can I cook?" },
];
```